**`IZoomVideoSDKVideoSource` (Zoom Video SDK for Linux)**

`IZoomVideoSDKVideoSource` is the interface for video injection in the Zoom Video SDK for Linux. Its `onInitialize` callback supplies three things: the `IZoomVideoSDKVideoSender` that sends raw video, a list of supported `VideoSourceCapability` values, and a suggested capability. `onPropertyChange` carries the supported list and suggestion without the sender. The Zoom plugin's API reference in anthropics/knowledge-work-plugins also lists `onStartSend()`, `onStopSend()` and `onUninitialized()`.

```cpp
class IZoomVideoSDKVideoSource {
public:
    virtual void onInitialize(IZoomVideoSDKVideoSender* sender,
                             IVideoSDKVector<VideoSourceCapability>* supportCapList,
                             VideoSourceCapability& suggestCap) = 0;
    virtual void onPropertyChange(IVideoSDKVector<VideoSourceCapability>* supportCapList,
                                 VideoSourceCapability suggestCap) = 0;
    virtual void onStartSend() = 0;
    virtual void onStopSend() = 0;
    virtual void onUninitialized() = 0;
};
```